`https://platform.claude.com/keys/workload-identity?tab=history` opens the authentication history page of the Claude Console, where the deny reason for a failed Workload Identity Federation exchange is shown. It is the first stop for an Azure workload that gets the `401` `authentication_error`, because that response (`Authentication failed`) does not reveal the cause. After reading the reason, decode the Microsoft Entra token and compare its claims with the registered federation issuer and the federation rule.